Resizing a sweater pattern involves stitch counts that must not be paraphrased, so a knitting assistant puts its latest exchanges back, verbatim, after the Claude API has summarized a long session. Those saved exchanges still contain Claude's thinking blocks, and the app runs on a model with preserved thinking.

The app is using compaction at a token threshold (beta), where the API summarizes once input tokens reach a set trigger, and the app pauses after compaction to reinsert recent turns. The reinserted turns do not keep their thinking, so it has to go. The developer can strip it from those turns before sending them, or let the API drop it with this setting:

```
prefix_mismatch_behavior: "drop_block"
```

Either way the stitch counts in the turns stay word for word. If the thinking itself must survive, compaction on demand (beta) allows that under certain conditions.